**`CustomToolUseID` points at an event**

The value of `CustomToolUseID` is an event ID, specifically the ID of the `agent.custom_tool_use` event in which a Claude Managed Agents agent called the tool. The field belongs to `anthropic.BetaManagedAgentsUserCustomToolResultEventParams` in the Go SDK's beta API and ties a result to the call it answers. It is written as a plain string. An answer should go out only after checking `evaluated_permission`, with an `ask` confirmed first and a `deny` never answered.

```go
CustomToolUseID: "sevt_abc123", // ID of the agent.custom_tool_use event
```